`"fastMode": true`, passed to Claude Code in `--settings`, was ignored by Opus 5.5 on Google Cloud's Agent Platform. Claude Code 2.1.354 changed it to run Opus 5.6 fast there at double the price, in the `global`, `us` and `eu` regions. Runs with `-p` show no notice of this.

```
"fastMode": true
```

The same version changed the `/fast` command in the terminal on that platform, so that it switches to Opus 5.6 where that model can run fast.